The header value `managed-agents-2026-04-01` opens access to agent configurations in Claude Managed Agents, and it is required. An agent configuration defines an agent's persona and capabilities through its model, system prompt, tools, MCP servers and skills. The feature is in beta on every model, so an agent built on `claude-opus-5-6` needs the same beta header as an agent built on `claude-haiku-5-5`.